**New to this. I shorten Claude's thinking text before saving it to my database, and now I get a 400 saying it "cannot be modified". Can I turn that off, or tidy the text some other way?**

The stored text has to match what the Claude API returned. Under preserved thinking, sending back a `thinking` block whose text has been truncated, summarized or re-wrapped produces `thinking_modified`, a separate 400 error with the wording "cannot be modified". Even reformatting such as re-wrapping lines triggers it.

Save each thinking block byte for byte and replay it the same way. Find the step in your storage layer that trims or reformats thinking text and exclude these blocks from it.